A greenhouse monitoring startup has Claude write intermediate tables to a scratch directory while it analyzes humidity logs. One developer proposes treating that directory as an archive and returning to it each season for year-over-year comparisons.

That plan conflicts with how the Claude API's code execution tool stores data. The tool runs in server-side sandbox containers, and container data is retained for up to 30 days. The limit covers everything processed within the container environment, including execution artifacts, uploaded files and outputs. The humidity logs and the scratch tables both fall under it, so the container can't serve as a multi-season archive.

Files that code execution creates in the Files API follow a separate rule and persist until you delete them. The startup can fetch those with `GET /v1/files/{file_id}/content`, or `client.files.download()` in the Python SDK, and keep the results for later comparisons.